Once their weights are in place, the protein design and prediction tools make no network calls: they run on the user's machine or cluster, where jobs require no egress. What does reach the model, under the organisation's program terms, is the prompts, any job output that Claude reads, and the files Claude opens or writes, such as target files, the `TOOLS.md` tool description, job scripts, result tables, the report and the dossier. Anthropic's Binder Gauntlet guide describes this division of data for its binder design sessions.